**Memo to engineering teams: Enterprise Frontier Safeguards goes on next week**

To: API, agents and developer tooling teams
From: the Organization Admin

Anthropic has approved us to offer Enterprise Frontier Safeguards (EFS) to our customers on Claude Platform, and I will turn it on for a workspace in the organization that carries customer traffic. Please read the item for your team and reply before I do.

**Agents team.** A workspace with EFS on refuses some features, and new Claude Managed Agents sessions are one of them. Sessions that already exist in that workspace will stop accepting new messages, so tell me about any that you still depend on.

**Developer tooling team.** EFS turns off Anthropic Human Review, which is an Anthropic team's review of what safety monitoring finds. That happens whether the workspace is new or existing. The consequence reaches past the one workspace: with Human Review off, Claude Code data sharing in the Development Partner Program ends for the whole organization.

**API team.** Never route protected health information (PHI) to the EFS workspace. EFS is not a HIPAA-eligible service, and a Business Associate Agreement (BAA) with Anthropic does not cover it. PHI that we would send on behalf of a customer falls under the same ban.

**Everyone.** Two parts of this change have no way back. Access Transparency, which records when Anthropic personnel access covered data, turns on permanently for the workspace. A customer-managed key is optional, but attaching one is also permanent, so raise any objection to the choice of key now.